`result.error.type: "thread_limit_error"` marks a Claude Managed Agents (beta) dynamic workflow run that ended by going over the server's limit on threads created across the run's whole life. A workflow run is a job that an agent starts to split large work among threads, and the limit is 1,000 threads. The count of a run's threads might still pass 1,000, so client code shouldn't treat that number as a hard ceiling. This lifetime total is separate from the 64 threads that can currently work at once, a number the API doesn't promise.